Structured outputs and strict tool calls are the two Claude API features whose responses can stop with `schema_enforcement_failed`, a stop reason that was new on December 21, 2026. The value means the output didn't match the developer's schema. It occurs in rare cases, on models later than Claude 5.5. Before switching to such a model, developers should handle this stop reason in their code and update their SDK.